Zero data retention (ZDR) is not transferable between accounts on Claude in Microsoft Foundry. ZDR held by a Claude Console organization does not reach an Azure subscription, and ZDR on one Azure subscription does not reach another. For Foundry calls to fall under legacy zero data retention (Legacy ZDR), Anthropic has to enable it for the specific subscription being used.